**Q: We've run agents on Claude Managed Agents for a while, some self-hosted and some with `unrestricted` networking. How do I keep web search and fetch to a known set of sites across all of them?**

Put the restriction on the tools. Neither `unrestricted` networking nor a self-hosted environment limits what `web_search` and `web_fetch` can reach. Domain filters control their reach whatever the environment: on the tool's entry in the `configs` array of `agent_toolset_20260401`, set `allowed_domains` (only these hosts) or `blocked_domains` (never these hosts).

```json
{
  "type": "agent_toolset_20260401",
  "configs": [
    { "type": "web_search", "name": "web_search", "enabled": true, "allowed_domains": ["arxiv.org"] },
    { "type": "web_fetch", "name": "web_fetch", "enabled": true, "allowed_domains": ["arxiv.org"] }
  ]
}
```

Both tools are listed here because each one has its own list.